Individual participant data (IPD), meaning data at the level of each participant, may be shared in deidentified form under the data-sharing policy of the clinical-trial-protocol skill in Anthropic's life-sciences repository. Access is for qualified researchers on reasonable request, after the primary manuscript is published, typically 6-12 months after publication. A data use agreement is required, and the request is submitted to the sponsor. The stated purposes are meta-analyses and secondary analyses, and the requester must specify a research question.